Every time Kwame tweaks the script for the bar under his Claude Code prompt, he opens a session, sends a message, and stares at an empty row, unsure what broke. He is a bootcamp student and wants a quicker way to find his mistakes.

The bar is Claude Code's status line, and its script is an ordinary program that reads JSON session data on stdin. He should test it independently with mock input before configuring it in the `statusLine` setting:

```bash
echo '{"model":{"display_name":"Opus"},"workspace":{"current_dir":"/home/user/project"},"context_window":{"used_percentage":25},"session_id":"test-session-abc"}' | ./statusline.sh
```

Running it this way exposes errors and hangs directly in the terminal. Kwame should confirm three things. The script prints something, because no output leaves the status line blank. It exits with code 0, because a non-zero code also blanks it. It finishes quickly, because a slow script blocks the status line from updating until it completes.